**`next_page` in the remote session messages response**

`next_page` is an opaque token returned by the Claude Compliance API endpoint `GET /v1/compliance/apps/sessions/remote/{claude_remote_session_id}/messages`. Passing its value as `page` on the following request retrieves the next page of the transcript. It is null when no rows exist after the current page. Because the token's format may change without notice, it should not be parsed and should not be stored long-term.